**Does Skill scanning check Skills uploaded through the Claude API?**

*We turned on Plugin security scanning in Claude Enterprise, so I assume the Skills we push to `/v1/skills` are being scanned too. And the ones added in the Console?*

Neither is scanned. Skill content scanning covers custom Skills in claude.ai and Claude Cowork, and the Claude API is outside its scope. Anything uploaded through the Skills API (`/v1/skills`) goes unscanned, and that includes uploads made from the Claude Console.

For API deployments, rely on two other controls. One is the manual review checklist, completed before deployment: read every file, sandbox the scripts, and check for adversarial instructions, network calls, credentials and exfiltration patterns. The other is version pinning of the Skills you deploy.